**Q: Admin here. Where do I see how the skills people uploaded did in the security scan?**

Go to **Organization settings > Plugins & skills** (claude.ai/admin-settings/skills) in your Claude Enterprise organization. Admins can find each item's result from skill and plugin scanning in two tabs there: "Inventory" and "Requests." The result is pass, warn, or fail, depending on what Claude found when it checked the skill or plugin for malicious content. Items that were already in the organization before scanning was turned on weren't scanned.